Several `content_block_delta` events of chunked partial JSON arriving after a gap is an expected pattern when a streaming Claude Messages API request uses tools. The gap is the time the model spends generating a tool argument, and the events that follow hold the finished key and value. The cause is the API's default buffering of tool `input`, which releases each key and value only after it is complete.